**Structured-output runs and what gets logged**

A structured-output run of the Claude Agent SDK, meaning one with `output_format` set, usually emits little prose and may narrate a line or two ahead of its tool calls. The Claude Cookbook's scheduled repository reviewer (Python, pinned to `claude-sonnet-5`) therefore takes logged findings from the reply's payload, not from streamed text. Printed blocks pass through `clip`, which caps them and marks any cut with `...`, so one long reply cannot flood a scheduled log.

```python
TEXT_LOG_CHARS = 400

def clip(text: Any) -> str:
    printable = "".join(char if char.isprintable() else " " for char in str(text))
    flat = " ".join(printable.split())
    return flat if len(flat) <= TEXT_LOG_CHARS else flat[:TEXT_LOG_CHARS] + "..."
```